Halfway through an upgrade, with the database backup just finished, a volunteer admin for a food bank has two directories open: the old Docker Compose stack and the new one. The pantry-routing agent runs on self-hosted Claude Managed Agents. Its encryption key was rotated after a suspected leak, so the key that signs workers' tokens must be replaced as well.

Run the commands from the old Compose directory. If the upgrade is already complete, stop running work first, use the running stack's directory, and start the new release again afterward.

```bash
docker compose stop cma-server
echo "DELETE FROM store_config WHERE key = 'worker_token_key';" \
 | docker compose exec -T postgres sh -c 'psql -U "$POSTGRES_USER" -d "$POSTGRES_DB"'
```

On 0.15.0 or earlier, the service is named `cma-onprem`, so stop that one. Every server must be stopped before the delete. The new release creates another signing key when it starts.